Before a budget meeting, a finance director at a publishing house needs to understand what the company spends on Claude. He wants something he can look at, along with a few sentences explaining it. Analytics Chat, available on the Claude Enterprise plan, gives both. It is the feature where users ask Claude plain-language questions about their organization's usage, and spend is one of the subjects it covers. Each reply has two parts: a display of the data, which is a chart, a table or a stat card, and a short written summary. The director opens the Analytics Chat tab on the Analytics page in Claude and asks about spend in ordinary words. He gets the display and the summary without exporting any data.